**Q: My pull request to anthropic-sdk-csharp adds a small public option that I didn't mention in the description. Will review care?**

It will. The REVIEW.md file in anthropics/anthropic-sdk-csharp tells reviewers to report as Important, the label it uses for these findings as well as for functional bugs, any new public name, parameter or option that the PR description does not list. Add the option to the description. The same list covers the repository's `CLAUDE.md`: a violation of that file is also reported as Important, and the reviewer is told to quote the rule that was broken.